**Troubleshooting: an older Claude integration returns errors after the rebrand**

*Symptom.* A service written against the Claude API in mid-2025 now gets an error on every request. The team notices that Anthropic's developer sites have new names and suspects that the rebrand broke the integration.

*The rebrand is not the cause.* On September 16, 2025, Anthropic unified its developer offerings under the Claude brand, and the developer interfaces were left alone. API endpoints, headers, environment variables and SDKs stayed the same, so existing integrations kept working without changes. What changed were names and web addresses:

| Former name | Current name | Address |
|---|---|---|
| Anthropic Console | Claude Console | platform.claude.com |
| Anthropic Docs | Claude Docs | platform.claude.com/docs |
| Anthropic Help Center | Claude Help Center | support.claude.com |

console.anthropic.com has redirected to platform.claude.com since January 12, 2026. The docs first moved to docs.claude.com, and then to platform.claude.com/docs on November 19, 2025, with a redirect from the earlier site.

*Check the model instead.* The Claude Sonnet 3.5 models were retired on October 28, 2025, and all requests to them return an error. If the service names one of them, that explains the failure.

*Pick a replacement with care.* Claude Sonnet 3.7 is a poor target, because its deprecation was announced on that same October 28. Claude Sonnet 4.5, released on September 29, 2025, is a later Sonnet model; at launch Anthropic called it its best model for complex agents and coding, with the highest intelligence across most tasks. Look up the present status of any candidate under Model deprecations before switching.